**The Safety Case JSON only gives me message IDs. Where do my reviewers read the prompt and reply?**

Follow `object_key`. In Enterprise Frontier Safeguards (beta), a Safety Case is Anthropic's request that your team investigate a set of messages, and each entry in its `transcripts` list has an `object_key` that locates a Transcript in your Case bucket. The key is `null` if Anthropic kept no copy. A Transcript is a readable JSON copy of one message, covering both your prompt and Claude's response.

Tell reviewers that it differs from the original call in three ways. MCP server tokens are redacted, thinking blocks are removed, and an image or a document can show up as a placeholder.